While writing tests for a code-generating prompt, a graduate student named Felix starts designing a sliding scale for syntax: a point off for each stray bracket, two off for a bad indent. The rules multiply quickly and he cannot finish them.

Code-based grading in Claude Academy's "Claude with Google Cloud's Vertex AI" course uses a pass-or-fail score instead. Each syntax validation function, written in Python, takes the model's output, applies `text.strip()`, and tries to parse the result as its own format. Successful parsing earns a perfect 10. A parsing error means the syntax is invalid, and the function returns 0. Felix needs three such validators, one each for JSON, Python and regex, all with this shape:

```python
import re

def validate_regex(text):
    try:
        re.compile(text.strip())
        return 10
    except re.error:
        return 0
```

The other two swap in `json.loads` and `ast.parse` with their matching exceptions.